**Outputs of qc_analysis.py**

`qc_analysis.py`, the pipeline of the single-cell-rna-qc skill in Anthropic's Bio-Research plugin (anthropics/knowledge-work-plugins), saves everything to `<input_basename>_qc_results/` unless `--output-dir` names another directory. It writes five files:

- `qc_metrics_before_filtering.png`: pre-filtering visualizations
- `qc_filtering_thresholds.png`: MAD-based threshold overlays
- `qc_metrics_after_filtering.png`: post-filtering quality metrics
- `<input_basename>_filtered.h5ad`: filtered dataset ready for downstream analysis
- `<input_basename>_with_qc.h5ad`: original data with QC annotations preserved